**Was Alexa+ already out everywhere on the day Anthropic said Claude was helping power it?**

It wasn't. At the time of Anthropic's announcement that Claude models are helping power Amazon's Alexa+, the rollout still lay ahead, and Anthropic described it in two stages. First, Alexa+ would start rolling out in the U.S. within the next few weeks. After that, it would become more widely available over the coming months. Both time frames were counted from the announcement and were statements about what was planned then. The United States was the starting market, and Anthropic described the later stage simply as wider availability.